**Self-test: true or false on EFS onboarding exceptions**

Each statement concerns a platform onboarding its customers ("end customers") to Enterprise Frontier Safeguards (EFS) on Claude Models on Google Cloud (Google managed). EFS is a beta feature (Preview on Google Cloud) that stores retained prompts and responses in a Cloud Storage bucket. A user profile is the record that identifies one end customer in requests.

**1. Every EFS end customer gets a freshly created user profile.**
False. Where a profile already exists, the platform marks that one as eligible.

**2. A customer who buys API access from the platform is created with `access_type` set to `passthrough`.**
True. Java and PHP name the field `accessType`; in C# and Go it is `AccessType`.

**3. The standard steps are enough for a customer who serves Claude to their own customers.**
False. The customer eligibility rules apply to that case. A product whose users can't prompt the model is another exception, with its own rules to follow.

**4. A platform can set a customer's own bucket on the profile while Anthropic's approval is outstanding.**
False. The data controls API (beta) returns a 400 error until the customer has proven that they own the Google Cloud project holding the key or bucket and Anthropic has approved the customer.

**5. A bucket that the customer holds counts as belonging to the customer's organization.**
False. Once set on a profile, it counts as the platform's, and a project can hold EFS buckets for just one organization.

**6. A project where another platform had EFS buckets 20 days ago should not hold the customer's buckets.**
True. The look-back period is 33 days, and it also covers the end customer's own organization. The customer uses a separate project instead.